**Three kinds of change, one commerce agent architecture**

Ali Shazal and Matthew Koen close Anthropic's "A guide to the anatomy of effective commerce agents" (September 2, 2026) by arguing that most of their design is not about the model. Tools call systems a business already runs. Skills encode procedures it already follows. Evals are its product requirements doc written as tests. The harness, the code that controls the agent's actions, enforces policy that would be enforced for any client. The authors then consider three future changes.

| Change the authors anticipate | What they say it takes |
|---|---|
| A better model ships | A config change with an eval sweep; everything else keeps working |
| A new surface, such as voice, or acting proactively on a fare drop before the user asks | A presentation-layer project, for a team that already has the evals and the tools |
| Agents that shop on behalf of users send some of the storefront's traffic | The same provenance, staging, and approval rules that keep the business's own agent in bounds |

The first two rows differ in where the work lands: a new model changes configuration, while a new surface changes presentation. The authors forecast that the architecture will outlast the chat panel, with the same agent serving these other surfaces. The third row lies further out in their forecast, and they expect the existing rules to be what lets a business open its tools to outside agents safely.

Anthropic's reference implementation of the architecture is the anthropics/commerce-agents repository. It contains the consumer agent and the merchant agent, runnable examples for retail, travel, telecom, and entertainment, and a Claude Code plugin whose eval-authoring skill follows Anthropic's recommended eval approach.